**Q: I'd like to train Claude on my own examples for a custom task, and we're on AWS. Is there a walkthrough, and what are the steps?**

Yes. The Claude Cookbook has a tutorial called "Finetuning Claude 3 Haiku on Bedrock", published August 19, 2024. It covers finetuning (further training a model on your own examples) for custom tasks on Amazon Bedrock, using the `boto3` Python library. Install that first:

```
%pip install boto3
```

The workflow has four stages:

1. Prepare a dataset as a JSONL file, meaning one JSON object per line.
2. Upload the file to Amazon S3.
3. Launch a finetuning job on Bedrock with `boto3`.
4. Host the finetuned model with Provisioned Throughput in Amazon Bedrock, then invoke it through the Bedrock API.